A sandboxed process that may read anything until told otherwise, yet may write nothing until a path is granted, is the default filesystem posture of Anthropic Sandbox Runtime (srt). The two halves have names. Starting from full read access and carving out denied regions, with exceptions re-allowed inside them, is the deny-then-allow pattern. Starting from no write access and listing permitted paths is the allow-only pattern that srt applies to writes.